A line cook has been pasting transactions into Claude by hand and wants to connect his bank instead. Personal Finance does that, in beta on Pro, Max, and Ultra plans in the US. It links banks through Plaid, a network that connects apps to banks. In Claude on the web, Claude Desktop, or the mobile app:

1. Open "Personal Finance" in the side menu, hovering over More if it isn't visible.
2. Select "Get started."
3. Choose goals or skip them, then select "Continue."
4. Select "Link accounts with Plaid."
5. On "Connect Plaid to Claude," review what Claude will be able to access and select "Continue."
6. In Plaid, choose the bank, sign in, and choose the accounts to share.
7. Back in Claude, wait for the accounts to show, then select "Link another account" or "Done."